**Questions before assigning a model to a long-running agent**

These answers draw on the model objects returned by the Claude API's beta List Models endpoint, `GET /v1/models`.

**Is the model still current?**
Read `lifecycle`, which is `active`, `deprecated` or `retired`. An active model has `deprecated_at` set to `null`. In the other two stages, that field holds the RFC 3339 time of the latest deprecation. The `created_at` timestamp gives the release time, though an unknown release date may appear as an epoch value.

**Can a tool call report that it is still in progress?**
That depends on `capabilities.async_tools`, which covers three things: the `wait_20261101` tool, a `tool_result` whose `status` is `running`, and subsequent results for that same call. Using any one of them with a model whose `supported` value is false produces a 400.

**What support exists for managing a growing context?**
Two separate fields answer this. `capabilities.compaction` describes server-side compaction through the top-level `compaction` parameter, with a `summarize` entry for that `compaction.type` value. `capabilities.context_management` describes context management and has entries for the strategies `clear_thinking_20251015`, `clear_tool_uses_20250919` and `compact_20260112`. The `compaction` object and each strategy entry may be `null`.

**Which thinking modes can the agent request?**
`capabilities.thinking.types` has one entry per type:

- `adaptive` leaves the decision of whether and how much to think to the model.
- `enabled` is extended thinking with `budget_tokens` set by the caller.
- `disabled` turns thinking off.
- `between_tools` also turns thinking off, but short progress updates that the model writes between tool calls come back as thinking blocks.